**Step 8 of `ncr-writeup`: finding the Quality Register**

Step 8 of the `ncr-writeup` skill, part of the Claude for Manufacturing plugin, has every run write one row to the site's Quality Register. A run handles a single nonconformance report (NCR), and the register is the page that lists all of them. To locate it, the skill tells Claude to look first at the `## Dashboards` line on the Open work page, next to run an `Artifact` `list` for the exact title "<Site>: Quality Register", and to create the register only if neither turns it up.